Setting `auth.type` to `oauth2_jwt_bearer` on a Bundle credential makes Claude Tag obtain access tokens itself. It signs a JSON Web Token (JWT) using RS256, trades it for an access token as RFC 7523 describes, and places that token in the `Authorization` header. The key used for signing goes in `private_key`, a required and secret field that accepts an unencrypted RSA private key in PEM format. The Claude Tag API is in beta and limited to Claude Enterprise organizations.